**New to the Claude Agent SDK here. I defined a code-reviewer subagent, but Claude keeps doing the review itself. Can I just tell it to use mine?**

You can, and explicit prompting is one of the standard fixes. Claude decides on its own when to spawn a subagent, so it may finish a task directly. Naming the subagent in the prompt you send to `query()` makes your intent clear, for example:

```python
prompt = "Use the code-reviewer agent to check the authentication module"
```

Refer to the agent by the name you defined it under. A second fix works alongside this one: give the subagent a description that states exactly when it should be used, so Claude can match tasks to it.